**Filling out a deployment template and there's a blank for location. What happens if I leave it empty for Claude Models on Google Cloud (Anthropic managed)?**

With the setting unset, the location is `global`, and `global` is the value to keep. You can drop the setting from the template or state `global` explicitly.

The location is read from the `ANTHROPIC_GOOGLE_CLOUD_LOCATION` environment variable, and the `ant` CLI also accepts it as the `--google-cloud-location` flag. Along with the project and workspace ID, it feeds the base URL that the client derives, in the `locations/global` segment.

It doesn't decide where inference runs. US-only inference is requested by setting `inference_geo: "us"` on each request, with the location still `global`.